**Q: What do I upload before Claude drafts our AI policy?**

Your organization's existing policies. Claude Academy treats these as the required context for the task, because they show Claude what you have already committed to and the language you use, so the new AI policy lines up with both. Candidates include:

- Data privacy or security policies
- Code of ethics or values statement
- Whistleblower policy
- Donor privacy policies, stewardship agreements or a donor bill of rights
- Employee handbook sections on technology use
- Vendor management or procurement policies
- Program overviews or program policy documents

In the worked example, a youth mental health nonprofit uploads its data privacy policy and its code of ethics as PDFs and tells Claude to align the AI policy with those standards.